A logistics firm runs a nightly code migration job on the Claude Agent SDK and plans to move it to Claude Opus 5. The owner wants firm limits on helper agents and spending, and has started writing a script that counts helpers and kills the job.

Claude Opus 5 delegates to subagents (helper agents) more readily than prior models, and deterministic caps for this already exist. When the harness is Claude Code or the Claude Agent SDK, they are:

- the `CLAUDE_CODE_MAX_SUBAGENT_SPAWN_DEPTH` environment variable, for depth
- the `CLAUDE_CODE_MAX_CONCURRENT_SUBAGENTS` environment variable, for concurrency
- the SDK's `max_budget_usd` option, named `maxBudgetUsd` in TypeScript, for spend

Older versions of Claude Code don't have these caps. The firm should update Claude Code and any pinned SDK version before pointing the harness at Claude Opus 5.